A Claude Desktop SSH remote session on a Linux or macOS host without SFTP runs with fewer features. Image and document previews are off, as are file attachments, the Changes pane, and plugins that Claude Desktop copies from the user's device. File downloads are also off, with one exception: text files up to 1 MiB can still be downloaded. For other files, the download option is either missing or fails with the message `Couldn't download <name>`.